**Tokenization, prediction and sampling in Claude**

Tokenization, prediction and sampling are the three steps Claude goes through to generate text for a prompt sent over the Claude API. Tokenization breaks the input into smaller chunks. Prediction calculates probabilities for the possible next words. Sampling chooses a token based on those probabilities. After selecting a single token, Claude repeats the entire process, and the repetition is what builds complete sentences.